**Q: To test my Claude Code mod's error handling, I made a stub throw. Isn't that how you simulate a failing call?**

A: No. Under `claude plugin test`, a stub that throws is skipped. A stub is a hook that answers your mod's call in Claude Code's place, and to fail a call whose stub normally returns `{ value }`, have it return `{ deny }` with a reason. The call then rejects in your mod:

```typescript
on('store.get', () => ({ deny: 'the reason' }))
```

With this stub registered, your mod's `$.store.get` rejects and your error path can run. Three calls are exceptions: `ui.toast`, `ui.log`, and `ui.status` don't reject.